Kashyap Coimbatore Murali's Claude Code ROI guide divides Claude Code users by plan type and lists three subscription prices as of its writing. Claude Pro is given as a predictable $20/month. Claude Max 5x is $100/month, for heavy development. Claude Max 20x is $200/month, for intensive workflows. The guide treats API users as a separate group, who pay per token.